When Anthropic has verified the identity of a plugin's developer, the Claude plugin marketplace shows the developer tier Verified on the listing. One plugin with this tier offers read-only access to a user's Treblle APIs, endpoints and related records, and it is filed under the Engineering and APIs categories. That plugin is Treblle.